**The key exists, but where do its details go?**

A customer who has just created an encryption key for Enterprise Frontier Safeguards (EFS) needs a destination for its details, and the platform has to write that destination into the instructions itself. The same editing pass identifies the customer. Their key is tied to their account with the platform by two IDs working together, the organization ID and the user profile ID. So, along with the organization UUID, a Claude Platform company puts the customer's user profile ID in place of each `<USER_PROFILE_ID>` in `customer-key-setup.md` before sending it.